Three researchers share an Ubuntu workstation, and all of them want to hand tasks to Claude. Their administrator has installed the app and wonders what else each account needs. One researcher suggests that a quick logout will pick up any permission change.

Tasks in Claude Desktop on third-party (3P) on Linux need access to the device's virtualization, which comes from membership in the `kvm` group. After installing the offline `.deb` package (Ubuntu 22.04 or later), the administrator runs this once for each person who uses the device, with that person's username:

```bash
sudo usermod -aG kvm <username>
```

Then the device must be restarted. Logging out and back in isn't always enough, so the researcher's shortcut can leave an account without access. After the restart, opening Claude Desktop and starting a task is part of checking the install.